Kenji is packaging an internal automation tool for Windows. He plans to use the container-based sandbox option and needs to know which extra package and JavaScript runtime it requires.

The experimental MXC backend of the Anthropic Sandbox Runtime (srt) works through the `@microsoft/mxc-sdk` package. It is an optional peer dependency that needs Node 24 or later, so Kenji has to install it himself.

A second route exists for an embedder that bundles the SDK. Such a program passes it to `initialize()` as the `windowsMxcSdk` option, an object with the SDK's `probe()` and `spawn()`. In that case srt does not resolve the package at all.

The runtime matters as well. Node 24 works with this backend. If Kenji prefers Bun, he needs a build whose `fs` streams accept `windowsHandle`.